The Claude API lists compaction and preserved thinking as a Messages API beta for nine models. They are Claude Fable 5.2, Claude Mythos 5.2, Claude Fable 5.1, Claude Mythos 5.1, Claude Opus 5.6, Claude Opus 5.5, Claude Sonnet 5.6, Claude Sonnet 5.5 and Claude Haiku 5.5. With these models, thinking blocks in the turns that follow an API-written compaction summary can stay valid. Requests need the `compact-2026-09-04` beta header.